**Q: My client sometimes pauses while reading a long response from the Claude for Government API, and the response ends early. I assumed the API would wait. Is there a timeout?**

There is one, and it is 30 seconds. Claude for Government release 2026.11.04.1 changed the API to end a long response when the client stops reading it for 30 seconds. The trigger is the client's pause in reading. If your code stops to do slow work partway through a long response, restructure it so that it keeps reading and never leaves the response unread for 30 seconds.